**Q: So I've got a peer set where one company only sort of fits, but dropping it makes my list look thin. What would Anthropic's comps skill say to do?**

Leave it out. Under the principle "Comparability is king," the comps-analysis skill in Anthropic's financial-services repository says it is better to exclude a company than to force a bad comp, a comp being a company used as a peer for comparison. Its red-flag guidance makes the same point in numbers: "Better to have 3 perfect comps than 6 questionable ones." The skill's output checklist returns to the issue before delivery, verifying that all companies are truly comparable and that the data comes from consistent time periods.